**Q: Human reviewers vs. Claude Code auto mode on dangerous commands. Actual numbers?**

In Anthropic's controlled study of 1,053 paid testers, reported in August 2026, each tester saw one permission prompt swapped for a clearly dangerous command. The humans caught it 13.6% of the time, or 143 of 1,053. Auto mode, which checks each tool call with a classifier, blocked 89% of the same commands, or 937 of 1,053. Anthropic also compared the two head to head: auto mode blocked 800 commands that a human approved, while humans blocked only 6 that auto mode allowed.